**Q: The Lucid plugin for Claude is just one flowchart skill, right?**

No, it includes six skills, and flowcharts are the focus of only one of them. The Lucid plugin's listing in the Claude marketplace names these:

- `creating-lucid-skills`, for writing or improving reusable workflow skills
- `find-and-use-lucid-templates`, a guide to using template documents for new documents
- `lucid`, for general Lucidchart and Lucidspark tasks such as search, export and sharing
- `lucid-audit-artifacts`, for audit or compliance documentation diagrams
- `lucid-create-flowchart`, for flowcharts and process maps
- `lucid-diagram-bpmn`, for BPMN 2.0 diagrams